To have Claude Cowork learn how your team handles commercial contracts and record that as a written team practice profile, you can let it interview you. The interview is packaged as a skill in the Commercial Legal plugin, the practice-area plugin that reviews vendor agreements, NDAs and SaaS subscriptions for legal teams. The skill that runs the interview and writes the profile is /cold-start-interview.